By default, Claude Code relies on an Anthropic allowlist to decide which channel plugins may push messages into sessions. An organization that wants its own selection can replace that allowlist with a list of plugins and their marketplaces, written in managed settings under `allowedChannelPlugins`. The custom list does not add to Anthropic's; it stands in for it. Channels must be allowed for the account first, so on Team and Enterprise plans and on Anthropic Console accounts with managed settings, the list has no effect until `channelsEnabled` is `true`.